A developer-relations writer, Grace, is preparing a talk on MCP Apps, the official Model Context Protocol extension for interactive user interfaces. An audience member asked last time whether one company runs it, and she wants an accurate list of who is involved.

The MCP Apps Working Group has three Leads, each on an initial term: Ido Salomon of MCP-UI (`@idosal` on GitHub), Liad Yosef of MCP-UI / Ora (`@liady`) and Olivier Chafik of Anthropic (`@ochafik`). Three more people hold the WG Member level: Anton Pidkuiko from Anthropic (`@antonpk1`), Max Stoiber from OpenAI (`@mstoiber-oai`) and Dominic Farolino from Google (`@domfarolino`). Grace can tell her audience that the group's six people come from MCP-UI, Ora, Anthropic, OpenAI and Google.